**Our app routes requests between `claude-haiku-4-5-20251001` and `claude-opus-5-6` depending on the job. If a tool definition asks for eager streaming, do I have to strip that flag for the smaller model?**

Leave it in. Fine-grained tool streaming, the Claude Platform feature that sends a tool's input to your client while Claude is still generating it, with no server-side buffering and no JSON validation, is available on every model. A single tool definition with `eager_input_streaming` set to `true` can go to either model on a streaming request.

Your router doesn't change the main risk. Since the API skips validation, the accumulated input can be partial or invalid JSON, and a `max_tokens` stop can cut a parameter off midway. Guard the parse on both paths.